`history: list[BetaMessageParam] = []` declares the application's own transcript in Python code that drives a message thread by hand instead of through the SDK's thread helper. A message thread (beta `message-threads-2026-08-12`, Claude Messages API) keeps a conversation on the server briefly, and no endpoint lists or reads one. This list is therefore the only material for a replay, which resends the full conversation in a new thread whenever the old one can't be continued.

```python
from anthropic.types.beta import BetaMessageParam

history: list[BetaMessageParam] = []  # your own copy of the whole conversation
```